**Legal terms and review for contributions to the Anthropic Terraform provider**

The Anthropic Terraform provider manages an Anthropic organization and its Claude Managed Agents resources as code. It is developed in the GitHub repository anthropics/terraform-provider-anthropic, whose CONTRIBUTING.md sets the conditions that an outside contribution has to meet.

The first condition is a signature. A contribution cannot be accepted until its author has signed Anthropic's Contributor License Agreement, or CLA. A CLA bot posts a prompt on the contributor's first pull request, and the contributor signs by replying to the bot's comment. Each contributor does this once, so later pull requests from the same person need no new signature.

A second agreement applies to work done for a company. When someone contributes on behalf of an employer, and that employer may have rights in the contribution, the employer should sign the Corporate CLA. This one is arranged by email, by contacting opensource-cla@anthropic.com.

The project's own license is the Apache License, Version 2.0, kept in the repository's LICENSE file. It comes with an exception: a file whose header names another license is under that other license. The repository's NOTICE file lists those files, so it is the place to check which parts of the code fall outside Apache 2.0.

Signing the CLA allows a contribution to be accepted, but it does not merge anything. Every pull request to the repository requires review from at least one maintainer before merging.